For two weeks, Priya, the executive director of an animal shelter, has put off sizing up a building campaign because she assumes she must first export and clean her donor list.

She can skip that step. In the Claude app, a goal number is enough for Claude to draw a gift pyramid, the tiered chart of how many gifts a campaign needs at each size, from the lead gift down. There is nothing to upload. Priya types the numbers directly in her prompt, for example: "We're considering a $1.5M campaign. Show me the gift pyramid, with the qualified prospects I'd realistically need at each tier." Claude fills in the rest of the shape with standard campaign math. Its prospect ratios are sector rules of thumb, so her shelter's real close rate may be better or worse.